The automated phone assistant at Lucía's car repair shop has started to bother her. Its hello sounds stiff, and she suspects that some callers are sent to the wrong place. She wants fixes, but she does not want anything changed without her say.

Her assistant is a Zeeg AI phone agent, so the `agent-tuning` skill in the Zeeg plugin for Claude applies. The skill directs Claude through three steps. Claude reviews the agent's calls through the Zeeg MCP tools, which come from the Zeeg MCP server that the plugin connects to. It then suggests concrete improvements in three areas: the agent's prompt, its greetings and its routing. Finally, it applies the suggestions that the user approves.

If Claude proposes a new greeting and a routing change, and Lucía approves only the greeting, the greeting is the change that Claude applies.